A division of labor in which developers mainly review pull requests while an AI tool handles most of the coding and testing is what one fintech team called agentic execution. The tool in that plan was Claude Code, Anthropic's command line coding tool. Moving toward this arrangement was the next goal named by CRED, a platform serving over 15 million users across India, in Anthropic's customer story about it.